**Q: Need a script that hits Claude Platform's Admin API and Compliance API. Which key, and can the same key summarize the results with Claude afterward?**

For the first part, use an Admin API key. That key works with the APIs that manage and report on an organization, and the Admin API and the Compliance API are two of them.

For the second part, no. An Admin API key can't call Claude, so the summarizing step needs another credential. A Developer API key, the kind that works with APIs such as Messages, Files, and Managed Agents, is one option. CLI sign-in with `ant auth login` on your own computer is another.